**Detecting a cut-off Claude stream in PHP**

*Q: My `foreach` over the Claude stream finished, so I have the whole message, right? I go straight to `$accumulator->message()`.*

A finished loop isn't the check to rely on, because a stream can end early. The Claude PHP SDK's `MessageAccumulator`, which builds the final message from stream events, has an `isComplete()` method that detects this case. Call it after the loop and before `message()`:

```php
use Anthropic\Lib\Streaming\MessageAccumulator;

$accumulator = MessageAccumulator::forMessages();
foreach ($stream as $event) {
    $accumulator->accumulate($event);
}
if (!$accumulator->isComplete()) {
    throw new RuntimeException('The stream ended early');
}

$message = $accumulator->message();
```

The `$stream` variable holds the result of `$client->messages->createStream(...)`. With the guard in place, a truncated stream raises your exception, and `message()` is reached only when the accumulator reports a complete message.